`enableWeakerNetworkIsolation` is a boolean option of Anthropic Sandbox Runtime (srt) that defaults to false. When enabled, it allows access to `com.apple.trustd.agent` in the macOS sandbox. Go programs such as `gh`, `gcloud`, `terraform` and `kubectl` need that access to verify TLS certificates when `httpProxyPort` is used with a MITM (man-in-the-middle) proxy and a custom CA (certificate authority). The srt README attaches a security warning: turning the option on opens a potential data exfiltration vector through the trustd service.